Before writing any code, a developer planning a fantasy-football advisor sketches the interface. Claude will think through a trade, call a tool for player statistics, and then write a recommendation. He assumes that only the final recommendation can be shown as it is produced, so he plans a generic spinner for everything before it.

That assumption is too narrow. Streaming on the Claude Messages API sends the response incrementally over server-sent events, and the stream is not limited to plain text. It includes deltas, meaning incremental pieces of the response, for three kinds of content: text, tool use, and extended thinking. His client can therefore process the output as it arrives in each phase, updating the interface or doing other work in parallel while the response is still being generated. The guide at https://platform.claude.com/docs/en/build-with-claude/streaming explains how to implement streaming.